A tidy-minded engineer at a recipe app named her Terraform role `anthropic-efs-deployer`, matching the project it serves. Now that role is refused whenever it touches the bucket it set up for Claude data.

The name is the cause. The policy on an Enterprise Frontier Safeguards (EFS) bucket refuses any IAM role whose name begins with `anthropic-efs-`. The only exception covers roles that live in the same AWS account, have no path, and are named `anthropic-efs-`, then the setup's 20 characters, then a hyphen. Those 20 characters are a digest made from `organization_id`, `user_profile_id` and `bucket_name`.

Editing the bucket policy is not the fix, since it should stay as applied. Any role of her own that needs the bucket, the one running Terraform included, should keep `anthropic-efs-` out of both its name and its path. A name such as `storage-deployer` meets that rule.